**Questions and answers about testing in anthropic-sdk-rust**

The answers follow the `CLAUDE.md` in the anthropics/anthropic-sdk-rust repository.

**Does a default test run call a real endpoint?**
No. A test that would is skipped unless an environment variable turns it on. CI runs `./scripts/lint` and `./scripts/test`, so run both before pushing. Calling their underlying tools directly is fine for a quick, targeted check.

**What is the mock server?**
Where `./scripts/mock` exists, `./scripts/test` starts a mock API server, which needs Node, on port 4010. It doesn't start one if one is already up or `TEST_API_BASE_URL` is set. Run alone, `./scripts/mock` serves `scripts/mock-spec.json.gz` unless given a spec path or URL, and `--daemon` runs it in the background.

**Are the generated tests enough for hand-written code?**
They only check shapes against the mock server, so behavior tests go in a hand-written file. Such tests use the public API with HTTP mocked, and request-shaping code is checked on the wire: method, path, headers and body. Each behavior change needs a test that fails before it and passes after, and both sides of a guard are tested.

**How should fixtures look?**
They are built from what the server sends, with keys and IDs that are obviously fake. A stream fixture omits a key that the server omits instead of giving it `null`. Input-only variations share one parameterized test, and changed process state, such as an environment variable, is put back.

**Is there a test that asserts no behavior?**
A tripwire test is one. It compares a hand-written list with the generated type that the list came from, fails when the spec changes only one of them, and names the hand-written code to update. A list that the compiler or type checker already checks needs none. Tripwires are a stopgap, and each goes away once the generator emits the dependent code.